"How do I know it's listening?" asks a developer who builds a crossword-clue generator on Claude Managed Agents (beta). His script waits for some ready message from the event listener before it sends the first request, and that message never comes.

The `ant` CLI gives no such signal: `ant beta:sessions:events stream` prints nothing when it connects. It also delivers only events emitted after the stream opens, so earlier ones never arrive on it. The working pattern, called stream-before-send, opens the stream, pauses briefly, and then sends the kickoff message:

```sh
exec {stream}< <(ant beta:sessions:events stream --session-id "$SID" --format jsonl)
sleep 1
ant beta:sessions:events send --session-id "$SID" \
  --event '{type: user.message, content: [{type: text, text: "Write five clues"}]}'
```

The `sleep 1` matters even with the right order, because an event sent too soon can still be missed. This loop needs `ant` 2.14.1 or later.